**Q: I assumed the PagerDuty integration in Claude Tag was an MCP server. Or is it the same thing as the connectors I set up in my own claude.ai account?**

It is neither of those. The PagerDuty connector for Claude Tag talks directly to PagerDuty's HTTP API, so no MCP server is involved. It is also separate from the personal connectors that a member adds in claude.ai.

An admin sets it up for Claude Tag in the organization settings, supplies a PagerDuty API key, and allows the PagerDuty API host, which is preset to `api.pagerduty.com`. Claude then uses that credential, which is its own and not a person's, in the channels where the connector is on.